"I paste the answer into three files by hand, then switch to a terminal to run the tests," a data engineer named Tomás complained. He had been using an AI chat as an adviser and doing all the typing himself.

With the Claude Code extension for VS Code, Claude does that work inside the project. It can read the files there, create new ones, edit existing ones, and run commands. Tomás can type a request in the extension's chat panel such as "add a helper module for date parsing, update the loader to use it, and run the tests." One default matters to him: on v2.1.283 or later, conversations start in auto mode, in which Claude makes an edit without asking. If he wants to approve each edit first, he switches to Manual mode.